Scalability and Reliability is a scope area in the charter of the Model Context Protocol (MCP) Transports Working Group. The work is at the transport level and includes connection management, resource efficiency, multiplexing and load distribution. It also takes in error handling, reconnection and resumption. The guarantees that a transport binding offers for delivery and ordering fall in this area as well.